**Decision Guide: Does TypeScript LSP Fit This Project?**

TypeScript LSP is a Claude Code plugin found in the Claude plugin marketplace on claude.com. It is presented there as a language server for TypeScript and JavaScript aimed at enhanced code intelligence, meaning a component that analyzes code so Claude Code can navigate and check it. The questions below help decide whether it suits a given codebase.

**Is the code TypeScript or JavaScript?** The plugin is built for those two languages. Check the file extensions: .js, .jsx, .ts, .tsx, .cjs, .mjs, .cts and .mts are all among the supported types, and support is stated for all major TypeScript and JavaScript file types. A project that mixes, say, .tsx and .mjs files falls within that range.

**Do you want IDE-style code intelligence in Claude Code?** According to the plugin's listing, its language server integration delivers the code intelligence features you would expect from a full IDE (integrated development environment). In practice that means being able to ask Claude to "go to the definition of this function", to "find all references to this variable", or to "check for type errors in this file".

**Must it be turned on each time?** No. Once installed, it activates by itself when you work with TypeScript or JavaScript files, and the language server keeps running in the background, analyzing code in real time.

**Have others adopted it?** The claude.com listing displayed an install count of 212,522.